**Q: Our finance and legal teams need different AWS roles and regions in the Claude add-ins for Office. Is there a way to set that per person?**

Claude for M365 supports per-user connection values for the LLM gateway, Bedrock direct, and Vertex AI direct paths. After initial setup, run this command from the `claude-for-msft-365-install` plugin inside Claude:

```
/claude-for-msft-365-install:update-user-attrs
```

It writes values such as gateway URLs, regions, or AWS roles as Microsoft Graph extension attributes on users. The manifest must set `entra_sso=1`, which makes the add-in read them at sign-in, where they arrive as claims in the user's ID token.

Store only non-secret values this way. Extension attributes are directory data that colleagues can likely read, so a credential such as `gateway_token` belongs elsewhere, for example in a bootstrap endpoint's response.